**The proxy started refusing requests after an update**

Ingrid, a network engineer, routes Claude Code traffic through a proxy that checks the `Proxy-Authorization` HTTP header. Her setup had relied on the token in the `ANTHROPIC_AUTH_TOKEN` environment variable to fill that header. After developers updated Claude Code at the end of June 2025, the proxy began rejecting their requests, although nobody had changed the token.

The cause was a deliberate removal. Claude Code 1.0.37 (June 30, 2025) removed the ability to set the `Proxy-Authorization` header via `ANTHROPIC_AUTH_TOKEN` or via `apiKeyHelper`. Both routes went away together, so moving the token from the environment variable to `apiKeyHelper` does not bring the header back.

Ingrid confirms the diagnosis with `claude --version`. On 1.0.37 or later, her proxy design cannot depend on either mechanism for that header.